**Q: Pitch Agent's pitch-deck skill, checking a CAGR projection: 2024 to 2030 counts as six years, not seven. Right?**

Right. In `calculation-standards.md`, the skill's calculation reference in Anthropic's anthropics/financial-services repository, n is the number of years between the base year and the target year, so 2024→2030 is 6 and 2025→2030 is 5. That n goes into the projection formula:

```
Future Value = Present Value × (1 + CAGR)^n
```

Present Value is the base-year market size. CAGR, the compound annual growth rate, is entered as a decimal, so 16.4% becomes 0.164. The file's worked example tests a claim that $22.1bn in 2024 grows to $55.0bn in 2030 at a 16.4% CAGR, and the claim holds:

```
22.1 × (1.164)^6 = 22.1 × 2.488 = 55.0
```